**We're on a Team plan and I ran `/team-onboarding` in Claude Code, but it never offered to share with my team. Why might that be?**

Check how the session is signed in. Claude Code 2.1.333 changed `/team-onboarding` on Team and Enterprise plans so that it offers team sharing only in a session on your claude.ai login. If the session you used wasn't on that login, the missing offer matches the new behavior. To be in the situation where team sharing is offered, start a session on your claude.ai login and run `/team-onboarding` there. The change applies in the same way to Enterprise plans.